A path written for the page envelope of a list response will be matched against individual items by default in the Anthropic CLI (`ant`). For list endpoints, the GJSON expression given to `--transform` runs once per item, which suits picking a field such as `id` from every agent. To run the expression over the entire page, add `--format raw`.

```sh
# per item
ant beta:agents list --transform id --format jsonl

# whole page
ant beta:agents list --transform '<GJSON path>' --format raw
```